**Code review: a paginated `skills/list` response**

A pull request adds `skills/list`, the method that enumerates Agent Skills, to a Model Context Protocol (MCP) server. The review applies SEP-2640, the Skills Extension proposal created 2026-04-23, which is Final and kept as a historical record that omits later protocol changes. These are the submitted entries from the first page:

```json
[
  {
    "uri": "skill://acme/billing/refunds/SKILL.md",
    "frontmatter": {
      "name": "refunds",
      "description": "Process customer refund requests per company policy"
    }
  },
  {
    "uri": "skill://pdf-processing/SKILL.md",
    "frontmatter": {
      "name": "pdf-processing",
      "description": "Extract, fill, and assemble PDF documents"
    },
    "resources": [
      {"uri": "skill://pdf-processing/SKILL.md", "digest": "sha256:d5e6f7a8...", "size": 5120}
    ]
  }
]
```

**Missing `resources`.** Each entry requires `uri`, `frontmatter` and `resources`. The `refunds` entry lacks the third, which makes it invalid. List its files, or write `"resources": "dynamic"` if the server generates this skill's content dynamically.

**Trimmed frontmatter.** The `SKILL.md` for `refunds` also declares `license`. The `frontmatter` field must be a verbatim JSON rendering of the YAML frontmatter, so restore it.

**Split entry.** The author sends the remaining `pdf-processing` files on page two. Entries are atomic, and a skill's `resources` set cannot be divided across pages. The cursor handling itself is correct: the result includes `nextCursor`, and the client returns it as the optional `cursor`, as with the base list methods.

**Caching attributes.** The server targets protocol version 2026-07-28. From that version onward the result also carries `ttlMs` and `cacheScope`, defined as for `tools/list` and `resources/list` in SEP-2549, so add them. A comment in the patch says a fresh listing guarantees the content. Delete it: these attributes are a freshness hint and a cache-scope marker, and the integrity and verification rules apply however fresh the cached listing is.